Items that keep running out get permanently under-ordered when their out-of-stock days are counted in the sales rate. An empty shelf does not mean nobody wanted the product that day. The remedy Claude is given is to divide units sold by the number of days the item was actually available, dropping stockout days from the denominator. Stockout periods are one of the velocity distortions that the inventory-planner skill, in Anthropic's small-business plugin, says to strip out.